An MCP server may need a fixed HTTP header on its requests, for example one that identifies a tenant or steers routing. Claude Desktop on 3P lets an administrator write such values directly into the server's `managedMcpServers` entry, and it sends them to that server's own origin and nowhere else. Anything that serves as a credential must come from the `headersHelper` script instead. The name-to-value object for the static values is `headers`.